# Annotated listing: the skeleton of a Python workflow watcher (Claude Managed Agents)

With dynamic workflows in Claude Managed Agents (beta), an agent can start a workflow run, which suits jobs with many pieces, such as hundreds of documents. The Python skeleton below assumes that `client` and `session` already exist. The SDK adds the `managed-agents-2026-04-01` beta header itself.

```python
open_runs: set[str] = set()
with client.beta.sessions.events.stream(session.id) as stream:      # (1)
    client.beta.sessions.events.send(                               # (2)
        session.id,
        events=[{"type": "user.message", "content": [{"type": "text", "text": task}]}],  # (3)
    )
    for event in stream:                                            # (4)
        match event.type:
            case "workflow_run.created":
                open_runs.add(event.workflow_run_id)                # (5)
            case "workflow_run.status_ended":
                open_runs.discard(event.workflow_run_id)
            # cases for custom tool calls, idles and termination go here
```

**(1)** Reading comes first. The `with` statement opens the session's event stream before any work is requested.

**(2)** The `send` sits inside the `with` block. `events.stream` and `events.send`, both given the same `session.id`, are the only SDK calls that this client needs: one reads events and the other posts them.

**(3)** The whole request travels as one `user.message` in the `events` list. Its `content` holds a text block, and `task` is the text of the request.

**(4)** The `for` loop dispatches on `event.type`. A type that has no `case` matches nothing and is skipped. `workflow_run.error` is one such type, and skipping it leaves the bookkeeping correct, because that event does not end a run.

**(5)** A run counts as open between `workflow_run.created` and `workflow_run.status_ended`, and `workflow_run_id` pairs the two events. The state is a set, not a boolean, so several runs can be tracked. After one run ends, the agent takes a turn and may start another, whose ID is simply added.

The skeleton has no exit yet. The finished loop breaks when the session terminates, or at an `end_turn` idle with `open_runs` empty.